**What's the top advice from Slack's product chief for companies putting people and AI agents on the same team?**

Reimagine every workflow. That was the biggest piece of advice that Jaime DeLanghe, Chief Product Officer at Slack, gave organizations trying to implement human-agent teams, meaning teams where AI agents and people hand work back and forth. In Anthropic's article "Turning conversation into knowledge: how Slack builds human-agent teams," she put it this way: "We're going to have to figure out how to change the ways that we're working, not just do more of the same kind of work faster. And that is going to be a team sport." In her view, speeding up existing work is not enough, and changing how work gets done is a shared effort.